Looking over a Compose file on a museum's VM, a part-time administrator wants to know which container dials out so that Claude can reach the collection database tools while the firewall stays closed to inbound traffic.

In MCP Tunnels (private beta), that container is cloudflared, Cloudflare's tunnel agent, which opens an outbound-only connection to Cloudflare's edge. The reference `docker-compose.yaml` defines it as follows, with the hardening, restart and logging settings omitted:

```yaml
cloudflared:
  image: cloudflare/cloudflared@sha256:6b599ca3e974349ead3286d178da61d291961182ec3fe9c505e1dd02c8ac31b0
  command: tunnel --no-autoupdate --config /etc/cloudflared/config.yaml run
  environment:
    - TUNNEL_TOKEN
  volumes:
    - ./config/cloudflared-config.yaml:/etc/cloudflared/config.yaml:ro
```

He can verify the image digest on Docker Hub at https://hub.docker.com/r/cloudflare/cloudflared/tags. The service takes the tunnel token from the `TUNNEL_TOKEN` environment variable, which he exports from `tunnel-data/tunnel-token` before starting it. The `:ro` suffix mounts `./config/cloudflared-config.yaml` read-only at `/etc/cloudflared/config.yaml`.